**Cloud provider model IDs and Claude Code's unknown-model report**

A mistyped Amazon Bedrock application inference profile ARN goes unreported in Claude Code: it looks at the model behind an ARN, and when it can't resolve the ARN it writes nothing. Silence is also normal for provider IDs that Claude Code maps to models it knows, including Microsoft Foundry deployment names containing a Claude model ID, Google Cloud's Agent Platform IDs ending in an `@` version suffix, and Bedrock IDs of the form `us.anthropic.claude-...`. The report omitted in all these cases is the `[claude-code:unrecognized_model]` line.